**Q: Hi! New to the Claude Agent SDK. In the commerce-agents repo's SDK runtimes I can't see a client to swap out. How do I move them to Foundry or Bedrock?**

The Agent SDK runtimes in Anthropic's commerce-agents repository select their platform through environment settings placed in `options.env`. The Anthropic API is the default. For the others, set the entry that matches your platform:

```
CLAUDE_CODE_USE_VERTEX=1    # GCP Vertex AI
CLAUDE_CODE_USE_BEDROCK=1   # AWS Bedrock
CLAUDE_CODE_USE_MANTLE=1    # AWS Bedrock, the alternative setting
CLAUDE_CODE_USE_FOUNDRY=1   # Microsoft Foundry
```

For an in-house gateway, set `ANTHROPIC_BASE_URL` in `options.env`. Bedrock accepts either `CLAUDE_CODE_USE_BEDROCK=1` or `CLAUDE_CODE_USE_MANTLE=1`; Mantle is the Bedrock endpoint that speaks the Messages API. This applies to the shopping agent and to the merchant agent, whose SDK name is `merchant_agent_sdk`.